Running Claude Managed Agents sessions on one's own machines, while limiting what each session's tools may touch, is the purpose of one demo among Anthropic's self-hosted sandbox examples. Its arrangement is one policy-governed sandbox per session, with the rules written by the user in `policy.yaml`. The sandboxes come from NVIDIA OpenShell, and the code is found in the GitHub repository anthropics/claude-quickstarts under `managed-agents/self-hosted-sandboxes/openshell`.